Two consolidations on a bookkeeper's list need to go. He created one a moment ago with the wrong wallet, and the other has been running for some time. Both are TRES Finance rollup rules, which aggregate repetitive sub-transactions into one entry per day or month, but they are removed in different ways.

Only rollup rules in PENDING status can be deleted through the TRES Finance API. A newly created rule starts as PENDING and activates on the next processing cycle, so the new mistake can be deleted while it is still pending. The older rule is active, and deleting an active rule requires contacting TRES support. The tres-rollup-rules skill in the TRES Finance plugin for Claude Code counts active rule deletion among the things not available via MCP, so Claude directs the bookkeeper to TRES support for that rule.